**Plan: script an export of every credential from our old vault and import them into a new one. Feasible?**

The export half won't return the secrets. In a Claude Managed Agents vault, the credential store that Anthropic manages for you, these five fields are write-only:

- `token`
- `access_token`
- `refresh_token`
- `client_secret`
- `secret_value`

You supply them, and API responses never include them. That holds for MCP credentials (`mcp_oauth`, `static_bearer`) and for `environment_variable` credentials alike. Your script would need each secret value from somewhere other than the old vault, such as your own records or the service that issued it, and would then write it into the new vault. Attach that vault through `vault_ids` when you create a session, since `vault_ids` is create-only.